**Retrospective: a lowercase path in a Go service**

*What happened.* A team had prototyped its Managed Agents integration in Python and was moving it into a Go backend. Managed Agents is the Claude Platform feature built around agents, sessions and environments, and the Anthropic SDKs support it in beta. The engineer doing the move typed the path from memory of the Python code, and it did not match the Go binding.

*Root cause.* The two SDKs spell the namespace differently:

```
Python:  client.beta.agents
Go:      client.Beta.Agents
```

The lowercase form was correct for the prototype. Python shares it with two other Anthropic SDKs, TypeScript and Ruby, and all three reach agents at `client.beta.agents` and sessions at `client.beta.sessions`. Because three languages agree, the engineer took the spelling for a universal one. The Go SDK capitalizes both segments.

*A second gap.* The Go code also had to name the types of Managed Agents events, and the engineer did not know what they were called. In `anthropic-sdk-go`, those event types start with `BetaManagedAgents`, so a search for that prefix lists them.

*What we changed.*

1. Ports now begin from the HTTP endpoint. We note whether the code concerns `/v1/agents`, `/v1/sessions`, `/v1/environments` or a related resource, since each has beta support in the SDKs.
2. The binding is then looked up in the target language's own repository under `github.com/anthropics/`, which holds the classes, methods, namespaces and fields for that language.
3. The search terms are `BetaManagedAgents`, `beta.agents`, `beta.sessions`, or the namespace equivalent in that language. For Go, the equivalent to try first is `Beta.Agents`.